**Q: `idle` versus `terminated` on a workflow run's thread: which one means it's over?**

`terminated` does. In Claude Managed Agents (beta), a thread that the server created for a dynamic workflow run can still continue when its status is `idle`, so treating `idle` as final will mark live threads as finished. An archived thread has status `terminated`, and the signal to watch is `session.thread_status_terminated` on the primary stream. That event tells you only that the thread is done. It doesn't say whether the thread returned a result to the workflow, and the server also archives threads that it had to stop while they were running. Label such a thread "done" in your UI and avoid labeling it "succeeded".